**Create, List and Get Federation Issuer (Anthropic beta Organization API)**

Create Federation Issuer, List Federation Issuers and Get Federation Issuer are three endpoints of Anthropic's beta Organization API. In order, they make a federation issuer, list the issuers and fetch one by ID:

```
POST /v1/organizations/federation_issuers
GET /v1/organizations/federation_issuers
GET /v1/organizations/federation_issuers/{federation_issuer_id}
```

Each needs an OAuth access token with the `org:admin` scope, and none accepts an Admin API key.